Halfway through cataloguing a museum's photo archive, an agent on `claude-opus-5-6` has its older messages swapped for a short recap by the developer's own code. Afterwards Claude works as though almost none of its token allowance had been used, and the job runs longer than planned.

The allowance is a task budget, a beta feature (header `task-budgets-2026-03-13`) that shows Claude an advisory countdown for the agentic loop. When client code compacts or rewrites the history between requests, the server has no memory of what was spent before the rewrite, so the countdown resets to `total`.

The optional `remaining` field solves this. Included in `task_budget` on the next request, it makes the countdown continue from where it left off:

```json
{ "type": "tokens", "total": 128000, "remaining": 83000 }
```

Here 45,000 tokens' worth of messages had been removed. Server-side compaction is different, since it does not reset the budget during a turn.